**Claude decides, the member decides, or an event decides**

Three things can set a piece of a Claude Enterprise plugin in motion. The task itself can, when Claude pulls in the instructions and files that the work requires: that piece is a skill. A person can, by entering `/` and a name to launch a saved prompt: that piece is a command. A session event can, with nobody asking, such as the moment before Claude uses a tool: the action that fires then is a hook.